The review-reputation skill in Anthropic's Small Business plugin limits what Claude may conclude from order data such as Shopify records: "Report what the data shows and nothing beyond it." Refunds are its specific example. If refund reasons are not recorded in the data, Claude is instructed to say they are unavailable instead of inferring why people asked for their money back.